Resumable Messages, a beta feature of the Claude Messages API, lets a single turn span several requests. This affects the `tool_use` stop reason, which says that Claude is calling a tool for your application to run. With the feature enabled, the tool calls can sit in earlier responses of the same turn, so reading only the latest response's `content` can miss them. Such requests follow the Resumable Messages steps for `tool_use`.